**Q: Claude Messages API, plain JSON schema. Which field?**

Put it in `output_config.format`. That object takes `type`, set to the string `"json_schema"`, and `schema`, which holds your JSON schema. This turns on structured outputs, so Claude's response follows the schema. The relevant part of the request body looks like this, sitting next to `model`, `max_tokens` and `messages`:

```json
"output_config": {
  "format": {
    "type": "json_schema",
    "schema": {
      "type": "object",
      "properties": {
        "name": {"type": "string"},
        "demo_requested": {"type": "boolean"}
      },
      "required": ["name", "demo_requested"],
      "additionalProperties": false
    }
  }
}
```

Note the two different `type` keys. The outer one names the output format, while the one inside `schema` belongs to the JSON schema and describes the top-level value as an object.